**Whose GitHub identity gets used when my self-hosted runner has the Anthropic git proxy on?**

It depends on the kind of session. In Claude Code self-hosted environments (public beta on Team and Enterprise plans), a runner started with `--use-anthropic-git-proxy` asks Anthropic to serve git for its sessions, an arrangement also called Anthropic-managed git. When Anthropic serves a session, three kinds of traffic go through Anthropic: the runner's clone, the session's fetches, and the session's pushes. That traffic authenticates with a short-lived token that belongs to the session. On the GitHub side, a user session relies on the GitHub OAuth token stored for the person who created it, while a bot or agent session relies on your organization's GitHub App installation token.